**Keeping Claude-created branches organized**

Code tab sessions in Claude Desktop that run with **Worktree** on work in isolated Git worktrees, and you may want the branches for those worktrees to be easy to group in your repository. Desktop can add the same leading text to the name of each worktree branch. To choose that text, open **Settings > Code** or **Settings > Claude Code** and fill in **Branch prefix**.